A personal Microsoft account in Claude's Microsoft 365 connector, available on Free, Pro, Max, and Ultra plans, connects Outlook and OneDrive but leaves several things out. SharePoint, Teams, and meeting transcripts aren't included. Within Outlook, it lacks mail filters, automatic replies, shared mailboxes, and shared calendars. Finding times when other people are free is also not part of what a personal account offers.